**One plugin for advisor skills and finance connectors**

Financial advisors who want Claude connected to their portfolio platforms, customer relationship management (CRM) systems and planning tools can get those connections in a single package, together with skills built around advisor tasks. Anthropic released that package as a plugin, describing its connectors as new and announcing in a changelog entry that it "is now available." Its name is Claude for Financial Advisors.